**A run of the social-content-engine skill, in order**

The social-content-engine skill in Anthropic's small-business plugin moves through numbered steps. Its gotchas file describes several of them, and they are laid out here in sequence.

**Step 2: the calendar.** Each row carries a Path column whose tag is either Canva (social) or Text-only (no Canva). The calendar is the skill's durable artifact and the reason it counts as a content operation rather than a campaign generator. The gotchas file warns against starting it blank on each run, since the owner would re-approve settled dates and earlier scheduled posts could be duplicated or dropped.

**Step 4: the pre-flight budget.** Claude is to state rows times candidates, the number of designs that results and the approximate API calls, then ask whether to go ahead at the default of 3 candidates per row. An owner who gets no such budget can hit `RATE_LIMIT_EXCEEDED` partway through the campaign with no clear recovery path.

**Step 6: design generation.** Canva designs are produced for social rows only. Email rows are never passed to any Canva endpoint.

**Before any caption is written: the voice profile.** Claude is told to read `../../../shared/voice-profile.md` and to return to its never-dos before every caption. Where a profile is missing, Claude constructs one from the owner's own posts and has it confirmed before drafting in quantity.

**Step 8: drafting.** Social rows receive captions. Email rows receive complete plain-text emails made up of a subject, a preheader and a body.

**Step 9: staging.** The social posts are staged, and the emails are shown inline so that the owner can copy them into their email tool.